**Pasted invoices in, database columns out: which Claude feature?**

*Our support staff paste supplier invoices into a text box, and every supplier words things differently. My app needs the customer name, date and total as separate values. What on Claude Platform should I be looking at?*

Use structured outputs. You send a JSON schema (a description of the fields and types you expect) along with the request, and Claude's response follows that schema. The invoice itself can stay as free-form text. What comes back is organized into the fields you named, such as `customer_name`, `date` and `total_amount`, so your code can read each one directly and write it to the matching column. Turning unstructured text like an invoice into readable fields is a core use of the feature.